Before committing to a full eval of the Tamberwick Home support agent, a user needs proof that the credential and model respond, plus some real token counts. The single-agent-loop-kit runbook gets both from two paid calls. A light task, `t08`, goes first and a heavy one, `t09`, follows, each run alone with `--only` under the variant name `probe`:

```bash
python3 evals/run_eval.py --variant probe --only t08
python3 evals/run_eval.py --variant probe --only t09
```